The original baseline in a Claude API cost-optimization pass serves as the comparison point exactly once, for the first lever (a single cost-cutting change). From then on, each lever's pass rate and cost per task are read against the most recent configuration that was kept. Every lever also ships as its own diff. That keeps a revert clean and makes it possible to attribute a change in cost or accuracy to the lever that caused it.